**My editor offers two `MessageCreateParams` to auto-import from the `anthropic` crate. I'm building a Claude beta request, and neither one says Beta. Which is it?**

Choose the one in `anthropic::types::beta::messages`. The module path is what separates them, because this type breaks the naming pattern of the Claude API Rust SDK. Most beta types carry a prefix, as `BetaMessageParam` and `BetaFallbacksParam` do, but the beta `MessageCreateParams` keeps its plain name.

```rust
// for client.beta().messages()
use anthropic::types::beta::messages::{BetaMessageParam, MessageCreateParams};
```

The other candidate, in `anthropic::types::messages`, belongs with ordinary `client.messages()` calls and `MessageParam`. When you convert an existing file to a beta request, check that import line in particular, since the type name in your code looks the same before and after the change.